**Per-message effort: immediate placement**

Per-message effort (Claude API, beta, select models) can target the reply to one specific `user` turn. When the effort `system` message sits directly after a `user` turn with new input, Claude's reply to that turn already uses the new level.

```json
[
  {"role": "user", "content": "Find the race condition in this scheduler design."},
  {"role": "system", "content": [], "output_config": {"effort": "high"}}
]
```

The level doesn't end with that reply. Later turns keep it until another message sets a different one.